Each cited `text` block in a Claude Messages API reply has its own `citations` array naming the `source` and `title` of the `search_result` it used. When `claude-opus-5-6` answers from two results, it divides the reply into several blocks, and connecting words such as a bold label sit in blocks without citations. This excerpt shows a label followed by a cited block.

```json
[
  { "type": "text", "text": "\n\n**Available plans:** " },
  {
    "type": "text",
    "text": "Acme Dashboard is available on the Starter plan at $10 per user per month and the Enterprise plan with custom pricing.",
    "citations": [{
      "type": "search_result_location",
      "cited_text": "Acme Dashboard is available on the Starter plan at $10 per user per month and the Enterprise plan with custom pricing.",
      "source": "https://docs.company.com/pricing",
      "title": "Pricing Plans",
      "search_result_index": 1,
      "start_block_index": 0,
      "end_block_index": 1
    }]
  }
]
```